**Retrying after an automatic resume fails on a message thread**

An automatic resume, provided by `betaAutoResumeMiddleware` in the Anthropic TypeScript SDK, continues a turn that stopped early. On a message thread (beta), if that resume fails or you leave its stream, trying again starts the call over. Output is billed again, and tools can run again. The thread keeps the call's container, plus its `system` and `tools` if that call created the thread. All of the call's other params and options must be passed again.